`delivery_health.traces` is a read-only block of `anthropic_telemetry_destination` in the Anthropic Terraform provider. It reports the most recent results of the deliveries of spans to an OpenTelemetry destination through three strings. `last_error` describes the latest failed delivery, `last_error_at` gives the time of that failure, and `last_success_at` gives the time of the latest successful delivery. The first two are null until a delivery first fails, and `last_success_at` is null until a delivery first succeeds.